"It worked when I tried it," says the technician at an auto repair chain after asking Claude for a parts quote. She is ready to switch off the old host. But the tunnel runs on two hosts, and her call may have gone through the very one that is leaving.

With a Claude Enterprise MCP tunnel on several clusters or hosts, a request can arrive at any install. Before stopping the departing one, repeat the test tool call until the `mcp-proxy` log of a remaining install shows `request completed` with status `200` or `202`. Run the log command within 2 minutes of the call, using that remaining install's own cluster context, name and directory. On Docker Compose:

```bash
docker compose logs --since 2m mcp-proxy | grep "request completed"
```

The only reason to skip this test is that calls already fail on every install.